**Q: I've used the Telegram channel in Claude Code, where the bot gives you a pairing code. Where's the pairing code for iMessage?**

There isn't one for your own messages. With the iMessage channel enabled in your Claude Code session, open Messages on any device signed into your Apple ID and send a message to yourself. It reaches Claude immediately, because self-chat bypasses the channel's access control with no setup.

Expect one macOS dialog along the way. The first reply Claude sends triggers an Automation prompt asking whether your terminal can control Messages, and you click **OK**. The reply text then appears in Messages, while the terminal shows only the tool call and a confirmation. The iMessage channel requires macOS, and channels are in research preview.